**Updating or removing an uploaded plugin or skill**

An Owner of a Claude Team or Enterprise organization who needs to update an uploaded plugin or skill, or take it away, uses one menu for both jobs: the item's menu in **Organization settings**. Removing an item that the organization uploaded is done with the delete option there. Adding another version of such an item is done by choosing **Upload new version**.